**Our mail server's cert is signed by an in-house CA. How do I get self-hosted Claude Managed Agents on Docker Compose to trust it?**

Start by checking `.env` for `SSL_CERT_FILE`. If it is already set, add your certificate authority (CA) certificate to that file. Otherwise:

1. Save the certificate beside `docker-compose.yml` as `ca.pem`.
2. Run `chmod go+r ca.pem`.
3. Uncomment the mount to `/etc/cma-server/ca.pem` in `docker-compose.yml`. If the `cma-server` service has its own `volumes:` list, add the mount there too.
4. Add this line to `.env`:

```text
SSL_CERT_FILE=/etc/cma-server/ca.pem
```

Whichever route applies, restart the server with `docker compose up -d --force-recreate cma-server`, and confirm that `docker compose ps cma-server` shows `healthy`.